**Declaring `tool_search_tool_regex` with the Python SDK**

`tool_search_tool_regex` is the name given to the Claude API's regex tool search, whose type is `tool_search_tool_regex_20251119`. It works on Claude 4.5 and later models and takes one entry in the `tools` list, shown here in Python:

```python
tools = [
    {"type": "tool_search_tool_regex_20251119", "name": "tool_search_tool_regex"},
]
```

Once it is declared, Claude looks for tools by writing a Python `re.search()` pattern into the `pattern` field of the call's input. Natural language queries are not what this variant uses. Matching ignores case, and a pattern can be 200 characters long at most.